**What video resolutions can I pick from in the Zoom Video SDK for Windows?**

The Windows API reference in the partner-built Zoom plugin (in the GitHub repository anthropics/knowledge-work-plugins) lists five, as values of the C++ enum `ZoomVideoSDKResolution`:

```cpp
enum ZoomVideoSDKResolution {
    ZoomVideoSDKResolution_90P,
    ZoomVideoSDKResolution_180P,
    ZoomVideoSDKResolution_360P,
    ZoomVideoSDKResolution_720P,
    ZoomVideoSDKResolution_1080P
};
```

The range runs from 90P at the bottom to 1080P at the top, with 180P, 360P and 720P between them. The list jumps straight from 360P to 720P. Each name repeats the enum name as a prefix and ends in a capital `P`, so 720p is written `ZoomVideoSDKResolution_720P`.